A head of business development installed the plugin himself and hopes his reps can get routine confidentiality agreements signed without waiting on counsel. No lawyer has yet looked at the team's positions. The nda-review skill of Anthropic's commercial-legal plugin (claude-for-legal repository) will not give him a GREEN result yet. GREEN routes an NDA to signature, and it is the only path to signature without lawyer review, so it cannot be issued against default or absent positions.

Before issuing GREEN, Claude checks whether the practice profile, the team's configuration file, contains an attorney-reviewed `## NDA triage positions` section. The skill gives its reason in the message Claude shows: "Issuing GREEN against defaults means a non-lawyer set the positions the next non-lawyer relies on."